Priya, a freelance backend developer, hit her usage limit in the Claude chat app one afternoon after a long design discussion. She figured she could switch to running coding work on Anthropic's servers instead, assuming that work done remotely would draw from a different pool.

It doesn't. Claude Code cloud sessions, which are Claude Code sessions that run on cloud infrastructure rather than on your machine, share rate limits with all other Claude and Claude Code usage in the same account. There is no separate allowance for them. What Priya does avoid is any extra bill for the hardware: the cloud VM carries no separate charge. Cloud sessions are available on Pro, Max, Ultra, and Team plans, and for Enterprise users with a seat that includes Claude Code. When she plans her day, Priya now counts chat, terminal work, and cloud sessions against one shared budget.